# Decision Guide: Claude Design, Claude Slides, Claude Docs or a Plain Artifact

Claude delivers standalone work as artifacts, outputs shown in their own window beside the chat. Three common deliverables have a dedicated experience on paid plans. Your plan must have these experiences turned on, and on Team and Enterprise your admin must have turned them on as well.

**If the result is visual, use Claude Design.** It covers landing pages, one-pagers, product mockups and interface prototypes. Bring in your design system and drafts come back in your brand. The canvas lets you drag, resize and align anything yourself.

**If you are going to present, use Claude Slides.** Give Claude the notes, report or conversation you already have, and it outlines, writes and lays out each slide. You can change any slide by hand, add your own images and present from inside Claude. PowerPoint and PDF export are there when you are ready.

**If the work is a written page that keeps changing, use Claude Docs.** A doc is a living rich-text page. Claude drafts while you watch, asks clarifying questions and uses comments to explain its choices. You and your colleagues can edit simultaneously, and changes save as you go.

**If you need a tool, a diagram or code, just ask in the conversation.** A dashboard of your team's numbers, a tracker you update weekly, an onboarding flowchart, an interactive page or working code needs none of the three experiences above. Claude builds these as artifacts on all plans, Free included.